**Fundraising work that Claude can take a first pass at**

A development director might need to test eligibility for a grant, write a proposal or letter of inquiry, get ready for a call with a funder and follow up afterward, send thank-you letters to donors, or draft the year-end appeal. Each of these begins the same way in Claude Cowork: the user says what the task is and provides the organization's documents. All five are covered by the fundraising skills in Claude for Nonprofits, alongside funder research and grant reporting.